**Starting over when Claude stays silent in Slack**

Once Claude Tag's silence in a Slack thread has lasted well beyond what the task should need, you can begin again. One option is to open a new thread and repeat the request. The other archives the current session and launches a new one that can still read the existing thread. Unfinished work is abandoned on restart and can't be resumed, and a quiet session might simply be busy with something long, so use this last. The command, sent in the thread, is:

```
@Claude !restart
```